Now that her agency's directory groups sync into Claude for Government, Lucia, an organization owner at a public health bureau, wants analysts and managers to get the right access without her editing each person.

**Group mappings** does this. Once directory sync (SCIM provisioning) is connected, it appears under **People** in the organization's admin view. There Lucia maps directory groups to seat tiers, which decide the models a member can use and how much, and to roles, which decide what a member can manage. Provisioned members then hold their mapped seat tier and role on the **Users** page.

For roles, she starts with a group that holds all of the organization's Owners and no one else, and maps it to Owner. Lasting changes belong in the mappings or the directory, since values set by hand can be overwritten while sync is connected.